**My scheduled task ran last night in Claude Code Desktop. How do I see what it actually did?**

Every run starts its own session, and you can open it from the task's history. In the **Code** tab, click **Scheduled** in the sidebar (or **Routines**, if your app uses the earlier name) and click the task to reach its detail page. Find the run in the **History** list and click its row.

Inside that session you can read what Claude did and review the changes it made. If the run is waiting on a permission prompt, you respond to it there too.